Two agents are planned for a travel startup. One compiles destination briefs from public websites, and the other is a catch-all helper for whatever the staff ask. The developer is unsure which of them should be able to go online.

Claude Managed Agents controls this through the `web_fetch` and `web_search` tools of the `agent_toolset_20260401` toolset. Each has an `enabled` flag in its `configs` entry. The flag should be true only when the job as described needs the web, so the brief writer qualifies. Its `tools` entry, for `client.beta.agents.create` in the Ruby SDK:

```ruby
{
  type: "agent_toolset_20260401",
  default_config: {permission_policy: {type: "auto"}},
  configs: [
    {name: "web_fetch", enabled: true},
    {name: "web_search", enabled: true}
  ]
}
```

The catch-all helper is a general-purpose, open-ended job, so it keeps `enabled: false` on both tools. The staff are told how to switch them on.